To save time last year, a landscaping company pasted one access credential into both of the servers that connect Claude to its job board. One server is now stopped for good, and the engineer is ready to cancel its credentials.

After a Claude Enterprise MCP tunnel install is stopped, ask an Owner (Owner or Primary Owner) to find its tokens by name on the tunnel's page and revoke them. That covers the install's own connect token and any setup token that it got.

The shared credential is the exception. If another install uses the same connect token, keep the token for now. Complete the remaining removal steps, and after the last one, finish by replacing the connect token on the other install. Giving each install its own connect token avoids this, since revoking one keeps the others connected.